`/claude-api customer-zdr-eligibility` helps write code that checks which end customers are eligible for zero data retention (ZDR). It is a Messages API subcommand of the `claude-api` Agent Skill, and it requires the latest version of Claude Code. Three conditions make it unavailable: Claude Code running through a cloud platform, Claude Code running through a Claude apps gateway, and telemetry being off.

```text
/claude-api customer-zdr-eligibility
```